Yuki, who builds apps for a language school, has a backdrop, a teacher's video and an interactive vocabulary panel to put on one meeting screen. She is unsure how to keep the backdrop from covering the teacher.

The immersive-mode examples in the Zoom plugin (Anthropic's `knowledge-work-plugins` repository) settle this with `zIndex`, the Zoom Apps SDK stacking value in which higher numbers sit on top. They use three levels. The background image, drawn on a 1280x720 canvas, goes at `zIndex: 0`, behind participants. Participants go at `zIndex: 1`. The webview overlay goes at `zIndex: 2`, on top of everything.

```javascript
await zoomSdk.drawImage({ imageData, x: 0, y: 0, zIndex: 0 });

await zoomSdk.drawParticipant({
  participantUUID: participants[0].participantUUID,
  x: 50, y: 100, width: 500, height: 400, zIndex: 1
});

await zoomSdk.drawWebView({
  x: 400, y: 600, width: 480, height: 100, zIndex: 2
});
```